**I assumed the reminder messages and the second checking pass in Claude's orchestration mode example were demo shortcuts. Should we redesign them for real workloads?**

Keep them. Four patterns carry over to a production harness unchanged:

- **Mode reminders:** mid-conversation system messages that announce the mode, refresh it and end it, on models and platforms that support such messages.
- **Standing consent:** the Workflow tool's description permits fan-out to parallel subagents without asking while the mode is on.
- **Journaling** of subagent runs.
- **A verification wave:** a second round of subagents that tries to refute the first round's results.

Only the execution substrate around them gets more robust. That typically means sandboxed orchestration scripts, a durable journal store, and a session-wide hard cap on subagents.